**Troubleshooting: thinking behaves differently after switching Claude models**

Thinking is the Claude API feature in which Claude reasons before answering, set through the `thinking` request field. Several of its behaviors are specific to the model, so moving the same code to another model can change results.

**The request now fails with a 400 error.** Each model treats `thinking` values in its own way. Read `capabilities.thinking.types` from the Models API for the new model. The error `adaptive thinking is not supported on this model` means the model offers only extended thinking, which is deprecated.

**The streamed reasoning panel is blank.** An app that shows a thinking summary as it arrives and then the answer needs summary text. Set `display` to `"summarized"` in `thinking`, because many models default to `"omitted"`. On Claude Opus 5.6 and Claude Sonnet 5.6, each summary comes only after the reasoning ends, so keep the stream open.

**Responses have no thinking block.** On some models, thinking stays off until `thinking` is set. With adaptive thinking, Claude also skips thinking for requests it can answer directly, and no effort level guarantees a block.

**Context use or cache hits look different.** The set of earlier thinking blocks that is retained varies by model, and thinking takes up room in the context window. Certain changes also invalidate the prompt cache, so look at what changed between requests. If an error mentions `thinking.cache_control`, move the `cache_control` breakpoint to a later block, which caches the thinking before it.

**Still stuck.** Send support the response's `request-id` header and the complete error message.